The gotchas file of the job-post-builder skill, part of Anthropic's small-business plugin, covers the case where a user already has a job post format on file. Claude is told not to expand that format silently to match the skill's reference, `job-post-structure.md`. It should map the existing format against the reference, identify the missing sections, and ask one question: "Your existing JD has X and Y — want me to add Z, or keep your current format?" JD here means the user's job description.